**The built-in browser's side panel**

Claude Desktop's built-in browser displays Claude's browsing in a side panel beside the conversation. While Claude works, you can follow along there or move on to something else. Links you select in the conversation open in the same panel. You can also keep steering the task from the web or your phone, provided Claude Desktop stays open and online on your computer.